A florist who has never looked at a list of caption options tells Claude, "Make the words on my video look clean and professional." Those adjectives have to become a concrete setting.

The quickdesign skill in the anthropics/claude-plugins-community repository maps a user's wording to the style presets of `quickdesign video subtitle`:

- No style request: omit `--style`, which uses `default`
- "TikTok-style", "creator selfie" or "single word pop": `tiktok`
- "clean", "professional", "minimal" or "editorial": `minimal`
- "music video", "lyric video" or "karaoke": `karaoke`
- "punchy", "attention grab", "hook style" or "viral": `reels-pop`

The florist's words point to `minimal`:

```bash
quickdesign video subtitle ./final.mp4 --style minimal -o ./final-subbed.mp4 --wait
```

If she also named a font, color or size, the skill says to apply the preset plus override flags.